Standing context is background set up in advance for an AI model, such as a project, saved instructions, or uploaded reference docs. Its benefit is that the user can stop re-explaining themselves. Claude Academy's AI Capabilities and Limitations course asks learners to sort their tasks by this need, since some tasks require standing context to be worth running, while others work fine cold, meaning from a bare request with no context supplied.